# What an agent forgets, and what it writes down

An agent built on the Claude API works inside a context window of limited size. Two features manage that window as a conversation lengthens. Context editing clears specific tool results, and it does so on the client. Compaction works on the server: when the conversation approaches the context window limit, it automatically summarizes the whole conversation. One removes selected pieces, while the other condenses everything.

The memory tool addresses a different need and can be paired with either feature. Available on every model, it lets Claude save files under `/memories` in storage that the application controls, outside the conversation. For a long-running agent, consider combining it with compaction. Compaction holds the active context to a small size with no client-side bookkeeping, and memory keeps the information that has to outlast a summary. A design decision made early in a task, for instance, remains readable in a memory file after the messages that discussed it have been condensed.

The same files can carry work across the boundary between sessions. When a software project spans several agent sessions, the memory files should be set up deliberately and not written ad hoc as work proceeds. Organized this way, memory becomes a recovery mechanism: each new session resumes from the state that the previous one recorded.

Two habits connect the sessions. At its start, a session reads the memory files, which restores the state of the project without another exploration of the code base or a retracing of earlier decisions. Before it ends, the session updates the progress log, the file that tracks finished and upcoming work, with what it completed and what remains. The next session then begins from an accurate starting point.